# Agent loop latency and compaction on the Claude API

An agent built on the Claude API rarely answers in a single model call. Each call has its own time to first token (TTFT), the delay before the model's response begins, so total latency contains a term of calls × TTFT. If an answer takes five calls, the user sits through five TTFTs along with the tool waits between them. Techniques for agent loop efficiency attack this term in two ways: they reduce the number of calls, and they run in parallel the calls that cannot be removed.

Long tasks raise a second problem. As turns pile up, a conversation can grow past the model's context window, and the earlier turns must then be condensed for work to continue. Compaction is the Claude API feature that does this: it writes a summary that stands in for those turns. Producing the summary takes time, and the trigger you choose determines who waits for it.

**Threshold compaction.** The API compacts once the conversation passes a token count. The request that crosses the line writes the summary before it answers, so that turn is slower for the user. The threshold cannot be set below 50K tokens.

**On-demand compaction.** Your code sends a separate request that returns the summary. When that request runs in the background, which is called background compaction, no turn has to wait for the summary.

Consider a chat session that works through ten insurance claims, each pasting in about 8K tokens. With a 50K threshold, one claim's turn absorbs the summary time. With background compaction started once the prompt passes 50K tokens, the summary is written off the user's path. Tasks short enough never to reach a threshold are unaffected by this choice.